An editor on a research publishing desk is told to expect a quarterly write-up and asks what files will arrive and whether a spreadsheet should come with them. For work produced under the earnings-analysis skill, in the earnings-reviewer plugin of Anthropic's financial-services repository, the primary deliverable is one DOCX report of 8-12 pages.

That report contains 8-12 embedded charts, 1-3 summary tables and a complete sources section with clickable hyperlinks. In Word, the links appear as blue, underlined document names that open with Ctrl+Click, not as plain text URLs. The tables stay at summary level because the skill assumes the reader has seen the initiation report. An XLS model update is only an optional deliverable for earnings updates, so a package without a spreadsheet can still be complete.